Ahead of quarterly planning, a head of product hands counsel a roadmap with a dozen AI ideas and asks which ones can move. Running them through the use-case-triage skill of the ai-governance-legal plugin, in Anthropic's claude-for-legal repository, triggers batch triage, which covers lists, backlogs and product roadmaps. Claude is told to work through each item and lead with a summary table:

| # | Use case | Classification | Key condition / blocker |
|---|---|---|---|
| 1 | [use case] | 🟢 Approved | — |
| 2 | [use case] | 🟡 Conditional | Impact assessment required |
| 3 | [use case] | 🔴 Not approved | Automated adverse decision — red line |

After the table, Claude expands every row that isn't a clean approval, meaning each conditional and each not-approved entry.